**Auto memory in Claude Code: an index and its topic files**

Auto memory is the set of notes that Claude saves for itself across Claude Code sessions. The notes cover your role and preferences, corrections you have given, decisions made about the project, and where to find information that lives outside the project. They are stored under `~/.claude/projects/`, where every project has a separate memory directory keyed by its repository path.

Inside that directory the notes are arranged in two layers. The first layer is the index, `~/.claude/projects/<project>/memory/MEMORY.md`, which points to topic files for detail. While auto memory is on, the first 200 lines of the index, capped at 25KB, load at session start. Claude creates the index and keeps it updated as it works, and you are free to edit or delete it.

The second layer is the topic files. Claude saves each memory in a file of its own, chooses the filename, and lists the file in `MEMORY.md`. A note about your job might become `~/.claude/projects/<project>/memory/user_role.md`. Topic files don't load at session start; Claude reads one on demand when a related task comes up.

Subagents, the helpers defined by Markdown files with their own system prompt, keep memory apart from the main session. One with `memory: user` in its frontmatter stores knowledge in `~/.claude/agent-memory/` while auto memory is on, and that knowledge persists across all projects. Project-scoped subagent memory goes in `.claude/agent-memory/` instead. The same limit applies in both places: the first 200 lines of the subagent's `MEMORY.md`, capped at 25KB, load into its system prompt when it runs.